An IT administrator at a logistics company runs Claude Desktop through a third-party provider, so employees don't sign in with a Claude account. A colleague at another firm sends him a list of approved servers as a template for keeping remote work in check, and he is about to deploy it.

He should stop first. SSH sessions in Claude Desktop run Claude Code on a remote machine, and the usual admin steps for users' computers are written for users who sign in with a Claude account. With a third-party provider, SSH sessions are off by default. Setting the `sshHostAllowlist` key, which lists approved hosts, can turn them on, so the template could enable the very feature he meant to restrain. He needs to read the third-party SSH guide before he deploys any settings key.